Docents at a maritime museum give short talks and would like a few slides for each one. The developer of their scheduling portal wants the smallest Python call that makes Claude return a real PowerPoint file rather than an outline.

Anthropic's pre-built `pptx` Agent Skill handles it on the Claude Messages API. An Agent Skill is a set of task-specific instructions and files that Claude loads when relevant. This request uses Claude Opus 5.6:

```python
response = client.messages.create(
    model="claude-opus-5-6", max_tokens=16000,
    container={"skills": [{"type": "anthropic", "skill_id": "pptx", "version": "latest"}]},
    tools=[{"type": "code_execution_20260521", "name": "code_execution"}],
    messages=[{"role": "user", "content": "Create a 3-slide presentation on X"}],
)
```

The portal swaps the docent's topic in for X. Here `container` makes the skill available, the code execution tool runs it, and no beta header is sent. The `.pptx` is written inside the container, and the response carries the file ID used to download it.